Marta runs the observability stack at a logistics firm, and one shared collector receives telemetry from several business units. She needs each unit's Claude Desktop traffic to arrive with a label that her collector can route on, and she is tempted to paste the collector's access token into the same place.

In Claude Desktop on 3P (third-party deployments), the managed-configuration key for the label is `otlpHeaders`, shown in the app as "OTLP headers" and available since version 1.2581.0. It is an object that maps header names to values, sent as static headers to the OpenTelemetry collector, for routing and tenants only:

```json
{
  "otlpHeaders": { "X-Tenant": "freight-ops" }
}
```

The token does not belong there. Credentials go through `otlpAuthMode` ("Collector authentication") or `otlpHeadersHelper` ("OTLP headers helper script"), so Marta keeps the tenant header static and authenticates with one of those two keys.